**I left `version` out of my subagent entry so it always runs the newest agent. That's how it works, right?**

No. In the Anthropic Terraform provider, a `predefined_agents` entry in an `anthropic_beta_agent`'s `subagents` or `workflows` settings that has only an `id` resolves to the latest version when you first apply it. After that it holds that version, even as the named agent publishes newer ones.

```hcl
{ agent = { id = anthropic_beta_agent.researcher.id } }
```

One event makes it resolve again: a change in its position in the list. Adding or removing an entry above it shifts its position, and it then moves to the latest version. To follow updates on every apply that changes the researcher, add `version = anthropic_beta_agent.researcher.version` to the entry.